Two failures in one morning puzzle the developer of a theater's seat-upgrade agent. One option seems to have no environment variable at all, however its name is spelled. Another option, moved into the YAML file for neatness, stopped the server from coming up.

Both behaviors are spelled out by labels in the configuration reference for self-hosted Claude Managed Agents. Most settings can be given either as a key in the YAML settings file or as a `CMA_` environment variable, but two labels narrow that choice:

- **File only:** no variable exists for the setting, so the settings file is the place to set it.
- **Environment only:** the server doesn't start when the setting appears in the file.

The theater's developer looks up each option's row, writes the "File only" one into the YAML, removes the "Environment only" one from it, and supplies that one through the environment.